While tracing a defect, a continuous-improvement engineer learns that the system logging machine data runs several minutes off the others. Nobody knew, and he wonders whether to correct for it and move on. The time-alignment reference of the `root-cause-capa` skill, in Anthropic's Claude for Manufacturing plugin, treats an observed clock skew as a finding in itself. If the alignment check turns up a drift that nobody knew about, it is worth reporting to the plant's IT independently of the investigation.

The reason is that the damage extends beyond one case. A historian running several minutes off has been quietly corrupting every correlation anyone has drawn from it, the reference says, including the ones drawn by hand in spreadsheets. Applying an offset serves the engineer's current timeline, while the report to IT raises the drift as its own issue.